A developer at a recipe-app company tracks storage use in the Amazon S3 bucket connected to her Claude workspace. Objects vanish from the normal listing after Anthropic deletes them, yet a listing of versions still shows them the next day. She suspects the deletes are failing.

They're working as designed. A bucket used as customer-owned storage for Enterprise Frontier Safeguards (EFS, in beta) keeps versions, so removal happens in stages:

1. The maintenance role, through which Anthropic deletes objects under `slab/` and `media/` on Claude Platform, deletes the object. This only adds a delete marker, and the old version remains.
2. At least 3 days later, the bucket's lifecycle rules permanently delete that old version.
3. The lifecycle rules then remove the delete marker.

Her monitoring should treat an old version seen within those first 3 days as normal. Because 3 days is a minimum, a version can also last longer.